**Q: We have a pile of finance systems and I'm not sure which are worth connecting to Anthropic's Finance & Accounting plugin. What does each type get used for?**

The plugin's README in anthropics/knowledge-work-plugins suggests four kinds of connection through MCP (Model Context Protocol) servers, naming products only as examples:

- **ERP or accounting system** (e.g., NetSuite, SAP): pulls trial balances, subledger data and journal entries automatically.
- **Data warehouse** (e.g., Snowflake, BigQuery): queries financial data, runs variance analysis and pulls historical comparisons.
- **Spreadsheets** (e.g., Google Sheets, Excel): used for workpaper generation, reconciliation templates and financial model updates.
- **Business intelligence (BI) platform** (e.g., Tableau, Looker): pulls dashboards, KPIs and trend data for variance explanations.

The relevant servers are added to the plugin's `.mcp.json` file.